**Code, model and human graders**

Code graders, model graders and human graders are the three main approaches to grading model outputs in prompt evaluation, as taught in Claude Academy's Claude with Amazon Bedrock course. A grader is whatever turns an output into measurable feedback. A code grader evaluates outputs programmatically with custom logic. A model grader has another AI model assess quality. A human grader is a person who manually reviews and scores outputs. Model and human graders can also compare two versions.